Teachers use a worksheet generator, written in TypeScript, in which Claude builds documents with the Claude API's code execution tool. The server downloads each file and saves it under whatever name came with it, in the application's own folder.

That is a path traversal risk: a name containing segments such as `../` could send the write outside the intended directory. Two habits prevent it. Always sanitize the filename with `path.basename()` before writing to disk, which keeps only the last part of the path, and save into a dedicated output directory.

```typescript
const safeName = path.basename(downloadedName);
const target = path.join("worksheet_output", safeName);
```

Here `downloadedName` is the name that arrived with the file, and `target` is where the server writes it. In Python, the matching function is `os.path.basename()`.